**Results-only `user` messages**

A results-only `user` message is one that an application builds from nothing but late results, the `tool_result` blocks that deliver the outcomes of calls earlier answered with `status: "running"`. Async tools on the Claude Messages API allow such a message after Claude has ended its turn. Its role is `user`, but the application produced it and the person did not. If Claude's next response contains a risky call, that message must not be counted as approval.